**One set of generated inputs, two uses**

Checking how Claude handles realistic inputs and gathering example pairs to show Claude both require a supply of believable inputs. The first activity is prompt evaluation. The second is prompt improvement through multishot examples, where Claude is given several input/output examples. Anthropic's Claude Cookbook notebook on synthetic test data, dated August 16, 2024, presents these as the twofold payoff of having Claude generate test cases for a prompt template.